# How to Expose a Gmail Inbox as an MCP Event (Python)

These steps follow the non-normative server SDK guidance of SEP-3415, the MCP Events Extension (created 2026-10-05), and use its Python example.

**1. Declare the event and write its check function.** A check function reports changes since a cursor, the server-defined marker of how far a subscriber has read.

```python
@server.event(
    name="email.received",
    description="New email arrives",
    input_schema={ ... },
    payload_schema={ ... },
)
async def check_email(context, arguments, cursor):
    if cursor is None:
        current = await gmail.history().get_current_id()
        return EventResult(events=[], cursor=current)

    history = await gmail.history().list(startHistoryId=cursor)
    events = []
    for msg in history.messages:
        if matches_arguments(arguments, msg):
            data = {"messageId": msg.id, "from": msg.sender, ...}
            events.append(Event(name="email.received", eventId=msg.id, data=data))
    return EventResult(events=events, cursor=history.historyId)
```

With no cursor, the function bootstraps: it returns the current position and no events. With a cursor, it queries Gmail from that point, keeps the messages that fit the subscription's arguments, and returns the new `historyId` as the next cursor.

**2. Write nothing extra per mode.** The same function serves poll, push and webhook delivery, and it does not need to know which one triggered the call.

**3. Rely on the default for push.** Gmail's history endpoint is a poll-only API, which suits poll-driven push. The SDK runs an internal polling loop for each push subscription, calls `check_email` periodically, and writes events to the stream. The alternative, direct emit with `server.emit()`, is meant for servers with true push sources such as webhooks, WebSocket listeners or change streams.

**4. Set a TTL cap for webhooks.**

```python
server = MCPServer(webhook_ttl=timedelta(minutes=30))
```

In webhook mode the SDK POSTs events with HMAC signatures to the subscriber's callback URL. Each subscription has its own TTL, and a TTL suggested by a client is clamped to at most the configured cap, here 30 minutes.